**Mixed audio or one participant's audio in a Zoom Linux bot**

A bot built on the Zoom Meeting SDK for Linux can handle meeting sound in two forms, as the Zoom plugin's Linux Meeting SDK guide shows. When it wants everyone combined into one PCM stream, it uses `onMixedAudioRawDataReceived`. When it wants a specific participant's audio, it uses `onOneWayAudioRawDataReceived`, which also receives a `uint32_t node_id`. Both pass an `AudioRawData* data`, read with `data->GetBuffer()` and `data->GetBufferLen()`. These callbacks belong to the raw audio delegate interface, `IZoomSDKAudioRawDataDelegate`.

```cpp
class ZoomSDKAudioRawData : public IZoomSDKAudioRawDataDelegate {
public:
    void onMixedAudioRawDataReceived(AudioRawData* data) override {
        pcmFile.write((char*)data->GetBuffer(), data->GetBufferLen());
    }
    void onOneWayAudioRawDataReceived(AudioRawData* data, uint32_t node_id) override {
    }
};
```